**Questions and answers on what the Infor plugin lets Claude do in M3**

*What problem does the Infor plugin for Claude address?*
Its Claude marketplace listing describes a sequence in two parts for Infor M3, the system in Infor CloudSuites with which the plugin starts. First comes tracing: Claude follows a purchasing or production issue to see how it affects customer orders and other orders that depend on it. Corrective action follows.

*Does the plugin only report, or can it change things?*
According to the listing, it does both. After the trace, the corrective action is taken in the system.

*Which corrective actions are named?*
There are four:

- creating orders
- releasing purchase orders
- confirming shipments
- adjusting inventory

*Which kinds of issue can a trace start from?*
The listing names two, purchasing issues and production issues.

*How are the plugin's tools named?*
Each listed tool has a name that starts with `M3_`. Examples include `M3_ARS200MI_SearchInvoices`, `M3_CPS100MI_SelTotalLoad`, `M3_APS450MI_CheckLineTol`, `M3_CMS055MI_LstByCustomer`, `M3_APS370MI_LstRecByPO` and `M3_CMS975MI_Search`.

*Do some tool names share more than the prefix?*
Several do. Five names begin with `M3_CMS975MI_`: `M3_CMS975MI_Get`, `M3_CMS975MI_GetKBURL`, `M3_CMS975MI_Lst`, `M3_CMS975MI_LstToggles` and `M3_CMS975MI_Search`. Two begin with `M3_APS370MI_`, namely `M3_APS370MI_LstRecByPO` and `M3_APS370MI_Search`.